"How to integrate APIs seamlessly," an Anthropic article from October 27, 2025, says that API integration typically starts with optimistic assumptions based on documentation: developers implement authentication flows, handle successful responses and process expected payloads. The article grants that this works for simple integrations with forgiving APIs. It adds that production reveals undocumented behaviors, naming rate limits that vary by endpoint, authentication headers that expire mid-request, and webhook retries that arrive out of order.